**What decides whether Claude calls a skill**

Whether Claude calls a given skill, a behavior Anthropic terms triggering, is influenced by just two parts of the skill's SKILL.md file. The instructions, which cover how to execute the task, are not among them. According to Anthropic's guide "How to create Skills," the two parts that count are the name, which identifies the skill, and the description, which states when to activate it. With the instructions, they make up the three core components of a skill.